**`retry_status` and the `exhausted` type**

`retry_status` is a field on `session.error` events in Claude Managed Agents (beta). Java and PHP name it `retryStatus`, and C# and Go name it `RetryStatus`. When its type is `exhausted`, the event is called an `exhausted` error. In a session with async tools, these errors don't all act alike: some of them end the thread's scripts, and those aren't counted as stops, after most of which scripts stay open.